At startup, a subtitle-translation service fires a throwaway request at each configured Claude model to learn whether that model lets reasoning be switched off. The developer would prefer a lookup to a trial request.

That lookup arrived in the Models API on October 5, 2026, as `capabilities.thinking.types.disabled`. From that date, `GET /v1/models` and `GET /v1/models/{model_id}` reported, for each model, whether it accepts the setting that turns thinking off:

```
thinking: {type: "disabled"}
```

The service can list the models once, read `capabilities.thinking.types.disabled` on each entry, and send the setting only to models that accept it. The check matters because support varies by model. Claude Opus 5.5, for example, launched on September 22, 2026, with thinking that can't be disabled, and it returned a 400 error for this setting.